**Q: What JSON file do I create for the `code` category in the Agent SDK workshop's freeform breakout? I can't find a shape for it.**

There is none to create. In the freeform breakout of Anthropic's Agent SDK workshop (anthropics/agent-sdk-workshop), `code` is an exception to the pattern of dropping JSON into `02-breakouts/freeform/data`. For this tool category, you point `DATA_DIR` at an actual code directory instead of at the freeform data folder. Categories such as `knowledge`, `schedule`, `support` and `ops` do have defined file names and JSON shapes, which explains why you expected one. If your agent's material is source code, leave it as a directory of code and set `DATA_DIR` to that location.